Building a monitor list, representing a share action and providing a canvas for video and share are the three roles in the Canvas & Actions category of the Zoom Video SDK for Linux. The API reference of the Zoom plugin for Claude gives one class for each. The monitor list builder is `IMonitorListBuilder`, the share action is `IZoomVideoSDKShareAction`, and the canvas is `IZoomVideoSDKCanvas`.